# Pull request description: Kubernetes values for self-hosted Claude Managed Agents 0.20.0

This change edits the copy of `cma-server-values.yaml` in the new archive's top directory. The old release's file stays untouched, because the old release doesn't start with a setting that it doesn't support.

```yaml
release: 0.20.0
server:
  config:
    workflows:
      enabled: false
  resources:
    limits:
      memory: 4Gi
```

**Memory limit.** Our namespace quota caps memory below the 6 GiB that each 0.20.0 server needs, and a server denied that amount doesn't start. We could raise the quota or set `server.resources.limits.memory` to `4Gi`. This change does the second, which keeps the old limits on both memory and session size. The key is a chart value, so it sits outside `server.config`.

**Workflows off.** Dynamic workflows default to on in 0.20.0. After the first run, rolling back means restoring a backup and losing later writes. The flag stays `false` until we agree to keep the release.

**Deliberately absent: `skills.store`.** We plan to keep skills in a bucket eventually. Once servers run with that setting, 0.18.0 and earlier won't start on our database, so it waits too.

**Reviewer, please check telemetry.** Deployments that use `inference.headers`, exported traces, or `OTEL_LOGS_EXPORTER` need a review of headers and telemetry for this release. We export traces. Skipping the review risks a server that fails to start, a server that exports its log, or rejected MCP and model calls.

**Pipeline note.** Our Google Kubernetes Engine (GKE) cluster is on 1.36.3-gke.1767000 or later, where the sandbox chart can refuse Helm 4.0.0 through 4.1.0. The deploy job must use Helm 3, or Helm 4.1.1 or later.